**Q: How many people at Block actually use goose? Only developers?**

At the time of Anthropic's case study on Block, around 4,000 of the company's 10,000 employees actively used goose, the open source AI agent also called codename goose, which Block powers internally with Claude in Databricks. Use was not confined to developers. Adoption spanned 15 different job profiles, among them sales, design, product, customer success and operations.